`SessionStart` at launch and every `Setup` event in Claude Code fire before the session's MCP servers are available to hooks. Launching with `--continue` or `--resume` counts too. For these events, Claude Code skips any `mcp_tool` hook (a hook that calls a tool on an MCP server) and never calls the tool. The debug log records the skip with this message, or the same one naming `Setup`:

```text
mcp_tool hooks are not available for the 'SessionStart' hook event (no MCP client context)
```